**Q: How do I compute the handshake signature for Zoom RTMS?**

Join three values with commas, in this order: the client ID, the meeting or session ID, and the stream ID. Run HMAC-SHA256 over that string with your client secret as the key, then encode the digest as hex. The Zoom plugin's RTMS connection architecture guide (in the `anthropics/knowledge-work-plugins` repository) gives it in JavaScript:

```javascript
const idValue = payload.meeting_uuid || payload.session_id;
const message = `${clientId},${idValue},${streamId}`;
const signature = crypto.createHmac('sha256', clientSecret)
  .update(message)
  .digest('hex');
```

Here `payload` is the webhook payload, and `idValue` is whichever ID it contains. Note that the secret is only the HMAC key and is not part of the message. RTMS requires this kind of signature on both of its WebSocket handshakes, signaling and media.